An audience definition has to be specific enough to guide both messaging and channel decisions. One way to reach that specificity is to describe who the people are (title or role, seniority, industry, company size), what drives them (goals, motivations, objections, pain points), how they act (past engagement, buying habits, where they consume content) and how close they are to a purchase (unaware of the problem, researching solutions, ready to buy). These are the demographic, psychographic, behavioral and buying stage dimensions used by `/campaign-plan`, the campaign brief skill in the marketing plugin of Anthropic's knowledge-work-plugins repository.